**A spreadsheet arrives at a PDF-only tool**

Arjun's connector files building permits and should take only PDFs. He declared this limit on the argument that takes the user's file and skipped server-side checks:

```json
"description": "A PDF of up to 50 MiB.",
"x-mcp-file": { "accept": ["application/pdf"], "maxSize": 52428800 }
```

A tester then got Claude to offer the tool a spreadsheet.

In the experimental MCP extension `io.modelcontextprotocol/files`, which Claude uses for connectors added from the Connectors Directory on MCP revision 2026-07-28, `accept` is only a hint. For size, Claude can refuse a file over `maxSize` before it calls the tool. The server still has to check both size and type itself.

Arjun was right to state the limits in `description` as well as in `x-mcp-file`, and he should keep doing so. What he needs to add is his own check. When he can't take a file, he returns a result with `resultType` `"complete"`, `isError: true`, and a sentence in `content` that the user can act on.